A beekeeping-records app has a helper script that calls GitHub to propose changes after each agent run. Its author wants to drop the script and give the agent GitHub's own tools, including the one that opens pull requests.

On Claude Managed Agents this takes two linked entries in the agent definition. The GitHub MCP server goes in `mcp_servers`, and an `mcp_toolset` entry for it goes in `tools`. In the TypeScript SDK:

```ts
const agent = await client.beta.agents.create({
  name: 'GitHub Agent',
  model: 'claude-opus-5-6',
  mcp_servers: [
    { type: 'url', name: 'github', url: 'https://api.githubcopilot.com/mcp/' },
  ],
  tools: [
    { type: 'mcp_toolset', mcp_server_name: 'github' },
  ],
});
```

The `mcp_server_name` value matches the server's `name`, here `'github'` in both places. No credential appears in this call. The GitHub MCP OAuth credential lives in a vault that is attached at session creation through `vault_ids`.